**Can I save the `ant` admin token in a file and finish EFS setup tomorrow?**

*I'm splitting our Enterprise Frontier Safeguards storage work over two days. We're a platform on Claude models on Google Cloud, and I treated the token like a normal API key.*

Don't count on a saved copy. The admin access token that you use for Admin API calls during storage setup for Enterprise Frontier Safeguards (EFS, in beta, which Google Cloud calls Preview) is short-lived. When a call comes back with a 401 error, fetch a fresh token by running the export command again, then repeat the call:

```bash
export ANTHROPIC_AUTH_TOKEN=$(ant auth print-credentials \
  --profile admin --access-token)
```

The `admin` profile here is the one created by `ant auth login --profile admin --admin`. A Console Admin API key is no substitute, because it can't save buckets or keys.